A developer's code-migration agent runs on a strong Claude model. To trim spending, he attached an inexpensive model that reads files and passes notes up to the main one. The monthly bill did not fall, although the helper's tokens are cheap.

This matches what eval-driven cost searches on Claude apps have measured. Cheap tokens pay by substitution, meaning the cheap model does the work instead of the strong one. They never pay by addition, meaning a helper running alongside a strong lead. The lead pays roughly an order of magnitude in its own tokens to consume the cheap help.

His setup is addition. The fix is to remove the helper and test single-model options on his eval: the strong model at lower effort, or a cheaper model tier doing the migration itself. Whichever holds quality at lower cost becomes the candidate.